The Claude Console, the web interface at `platform.claude.com`, has no organization switching for Claude Platform on AWS, the Anthropic-operated offering that you access through an AWS account. Reaching another organization takes a new sign-in. Sign out of the Claude Console first, then authenticate again through the AWS Console with the IAM role for the AWS account of the organization that you want to open.